A SQL tuning assistant removes its delegation tool and lowers its thinking setting whenever the user asks for lighter answers. Anthropic's orchestration mode example for the Claude API (Python SDK, `claude-opus-5-6`) avoids that branching. Its main loop makes the same streaming call with the mode on or off:

```python
with client.messages.stream(
    model=self.model,
    max_tokens=64000,
    system=SYSTEM_PROMPT,
    output_config={"effort": EFFORT},
    tools=[WORKFLOW_TOOL, BASH_TOOL],
    messages=self.messages,
    timeout=REQUEST_TIMEOUT_SECONDS,
) as stream:
    response = stream.get_final_message()
```

`EFFORT` is `"xhigh"`, set at the top level with no beta header, and the timeout is 600 seconds. `WORKFLOW_TOOL` fans work out to subagents. Mid-conversation system messages, on models and platforms that support them, carry the mode. With it off, the Workflow tool returns to per-request opt-in. `BASH_TOOL` commands run on the local machine without a sandbox.